**I've used a few Claude plugins before and like to know the housekeeping side first. Apart from its GEO, post and brand identity tools, what does Notra list for things like projects, scheduling and integrations?**

Notra, the AI search visibility plugin in the Claude Marketplace, lists eleven such tools, covering projects, schedules, event triggers, skills, integrations and chats:

```
create_project
delete_project
create_schedule
delete_schedule
create_event_trigger
delete_event_trigger
create_skill
delete_skill
create_github_integration
delete_integration
create_chat
```

Projects, schedules, event triggers and skills each have a matching create and delete pair. Integrations differ slightly in naming: the create tool is create_github_integration, which names GitHub, while the delete tool is the general delete_integration. For chats, the tool listed is create_chat.